A tenant with no legal training who reads a summary of a sublease could be confused by terms of art that an attorney takes in at a glance. For such a reader, a summary generated by Claude should leave that confusing legal jargon out. Every audience should get text that is plain to follow. The success criterion covering this audience-dependent clarity is readability.